**Q: Our PR got a skip message from Claude about the spend limit "for this repository" being used up. I didn't know a single repo could run dry. When does that clear?**

Spend resets on the first of the month, in UTC. The wording "monthly spend limit for this repository is used up", inside Claude's "⚠️ Code review skipped" comment, means the repository's monthly spend limit has too little left to pay for another Code Review run.

If waiting for the reset is too slow, ask an Owner to raise the repository's limit. Whichever route you take, get the skipped review afterward by having someone with write access comment `@claude review` on the pull request.